Kenji coaches a youth swim team and keeps practices, meets and family plans on different calendars on his Mac. Before agreeing to an extra session, he wants to ask Claude what is already scheduled, and he is curious which tools would be involved.

The Airmail plugin in the Claude marketplace connects Claude to the Airmail email client for macOS through Airmail's MCP server, and managing calendars is among its stated capabilities. The calendar tools on the listing include two:

```
list_calendars
list_events
```

By name, `list_calendars` fits his question about which calendars exist, and `list_events` fits his question about what is on them.

Scanning the rest of the tool list, Kenji would also find three entries outside the message, account, alias and calendar groups:

```
manage_capabilities
start_convo
share_icloud
```

All five names appear under the Tools heading of the Airmail listing.